**Can a self-hosted session use a memory store?**

Teams that host their own sandbox for agent sessions may ask whether those sessions can have memory attached. The answer Anthropic gave in the Claude changelog on August 19, 2026 is yes: a session running in a self-hosted sandbox is also able to attach memory stores. This capability belongs to Claude Managed Agents, and the entry announcing it is marked with the API account type.